**`tag_key_not_list` and `tag_value_archived`**

These two `400` codes from the Claude Admin API's project tags beta concern a tag key that takes any value. `tag_key_not_list` means that you can't list the key's values or add to them, so set the value on a project without adding it. `tag_value_archived` means that the value is archived on the list that the key keeps, so use another value. Each code appears in `error.details.error_code`.